**A handler wired to the wrong moment**

A roofing contractor's estimating app supplies lumber prices to an agent through a custom tool. The code collects requests and replies only when the session reports that it's idle. With large bids, the replies go out very late.

Large bids become workflow runs in Claude Managed Agents (beta): programs, written by the agent, that run many agents in separate threads. One thread can wait on the client while others work, and the session can stay `running` all that time, so `session.status_idle` is the wrong trigger. The app should answer inside its handler for `agent.custom_tool_use`, as soon as the event arrives.

Delay can also waste the answer. Once the server has archived the thread that made the call, a tool result for it has no effect and can return 400.